A platform engineer named Tomasz has written several event-driven scripts for a Claude Code plugin and wonders whether any tooling exists to check them before he ships. Such scripts are called hooks, and they run in response to Claude Code events.

The hook-development skill, part of Anthropic's plugin-dev toolkit, ships three development tools in its `scripts/` directory. Each covers a different part of the work. `validate-hook-schema.sh` checks the structure and syntax of the hooks.json configuration. `test-hook.sh` runs hooks with sample input before deployment. `hook-linter.sh` checks hook scripts for common issues and best practices.

Tomasz can therefore check his configuration file, try out each hook's behavior, and review his script code using three utilities from the same folder.